A `static_bearer` credential puts a fixed bearer token for an MCP server into a Claude Managed Agents (beta) vault. The token may be an API key, a personal access token or something similar, and no refresh flow is involved. This Python example stores a Linear key in an existing `vault`:

```python
bearer_credential = client.beta.vaults.credentials.create(
    vault_id=vault.id,
    display_name="Linear API key",
    auth={
        "type": "static_bearer",
        "mcp_server_url": "https://mcp.linear.app/mcp",
        "token": "lin_api_your_linear_key",
    },
)
```

The `token` value is write-only.